Diagnosing failed structured output got easier in release 0.3.260 of the Claude Agent SDK for TypeScript. Validation errors began to state which key was at fault, which values were allowed, and what the actual length or count was. In the same release, the most recent StructuredOutput tool error started being appended to the result that reports exhausted retries. That result type is `error_max_structured_output_retries`.